A lead developer at a small events firm wants one tidy class that the rest of her team can call for participant messaging, so that SDK details stay in one place. The Zoom plugin's Windows example for the Zoom Video SDK, in Anthropic's knowledge-work-plugins repository, offers `CommandHandler` as a wrapper for the command channel, which exchanges custom data between participants. Its header includes `zoom_video_sdk_interface.h` and uses `USING_ZOOM_VIDEO_SDK_NAMESPACE`. Teammates send with `SendToAll` or `SendToUser`, check `IsConnected`, and register their own logic through `SetMessageHandler`. The delegate feeds events in through `OnCommandReceived` and `OnConnectResult`.

```cpp
bool SendToAll(const std::wstring& command);
bool SendToUser(IZoomVideoSDKUser* user, const std::wstring& command);
bool IsConnected() const { return m_connected; }
void OnCommandReceived(IZoomVideoSDKUser* sender, const zchar_t* command);
void OnConnectResult(bool success);
using MessageCallback = std::function<void(IZoomVideoSDKUser*, const std::wstring&)>;
void SetMessageHandler(MessageCallback callback) { m_callback = callback; }
```

The callback receives the sending user and the command text.